Making the `lib/zoom_video_sdk` directory findable can be done in two ways for the Zoom Video SDK on Linux. The recommended one is to set it in the CMake RPATH, a library search path built into the program. The other is to inspect the library path and append the directory:

```bash
# Check library path
echo $LD_LIBRARY_PATH

# Add SDK lib directory
export LD_LIBRARY_PATH=$LD_LIBRARY_PATH:/path/to/lib/zoom_video_sdk
```

These are the solutions that the partner-built Zoom plugin's Qt5 guide, in the knowledge-work-plugins repository, gives for the error "libQt5Core.so.5: cannot open shared object file".